**Q: We're scaling up coding agents, and I assume the smart investment is getting more code out of them. Would the Datadog team agree?**

The Datadog team advises the opposite. Its best practices, published in Anthropic's July 21, 2026 article on Temper (Datadog's kernel for verifying and deploying agent-written specifications), say to assume that verification, not generation, is the real bottleneck. Agents already produce code faster than any team can review it, the team says, and failure modes pile up in the gap between what is generated and what is proven. Its recommendation about that gap is direct: "Invest there, not in more throughput."